The Lovable plugin for Claude bundles the official Lovable MCP server, the Model Context Protocol server through which Claude reaches Lovable's app-building tools. The plugin's marketplace listing on claude.com gives two properties of that server: it is remote, and it uses OAuth 2.1 for authorization. As a result, the listing says, the user has no API keys to configure.